A plugin marketplace update in Claude Desktop on 3P can replace the folders of all of that marketplace's plugins on the device. Any changes that a user made to the files in those folders are then lost, and so are files that a plugin saved in its own folder. Plugins distributed through a marketplace should save their data somewhere else, such as in the user's home folder.